`claude_plugin_created` and `claude_plugin_version_created` are Compliance API Activity Feed events for plugins in Claude Enterprise organizations. The first is emitted when a plugin is created by an upload, through the Plugins API or in claude.ai, or by an accepted request to publish. The second is emitted when a version is stored. A plugin created by a Git synchronization emits only `claude_plugin_version_created`, and versions that a Git synchronization stores are attributed to a `system_actor`.